Boxes drawn around birds in a feeder-camera app keep landing slightly beside the birds. The developer has been stacking correction factors onto the numbers that Claude returns. The cause is that Claude reports pixel positions in the image it processes, which is the upload after it has been resized to fit the model's native resolution.

The most reliable remedy on the Claude API is to do that resize in the app, before uploading. Shrink each frame to the largest aspect-preserving size within the model's edge limit and visual token limit, send that copy, and draw on that same copy. The frame the app holds is then exactly the one Claude processes, so the coordinates need no conversion. On a standard-tier model, a 1920×1080 frame should be sent at 1456×819. Spot-check results visually before processing at scale, because Claude's spatial reasoning has limits.